**Six categories of tax data readable in Claude**

Transactions, filings, nexus status, customers, exemption certificates and product mappings are the six categories of tax data that Claude can read through one marketplace plugin. The data lives in Anrok, and the plugin that exposes it is also called Anrok. Read access depends on connecting the plugin, as its listing puts it: "Connect Anrok to read transactions, filings, nexus status, customers, exemption certificates, and product mappings."